A paralegal who has just joined a furniture maker's legal team wonders why a threatening letter from a customer wasn't filed with the company's ongoing disputes, or beside the letters the company itself sends.

The team uses the litigation-legal plugin from Anthropic's anthropics/claude-for-legal repository on GitHub, which keeps three folders apart. `matters/` is the tracked portfolio, `demand-letters/` holds outbound demands, and `inbound/` holds correspondence arriving from outside. Incoming items get their own folder because they follow their own workflow: read, triage, decide, then respond or escalate to a matter.

That last step is a choice. Not everything that comes in becomes a tracked matter, so the customer's letter starts in `inbound/` and leads to a matter only if the decision after triage is to escalate it.